Version 1.0 of the Anthropic Cyber Defender Program Requirements was the initial version, and its effective date is November 16, 2026. The requirements apply to organizations approved to offer managed services or constrained products through the Cyber Verification Program, and they supplement the Anthropic Cyber Defender Partner Addendum. Anthropic may update them as provided in Section 9(b) of that Addendum, and each version states its own effective date.